A learner who wants depth on the human skills of using AI needs a different Claude Academy course from one who wants to understand the machine those skills respond to. The machine-side context comes from AI Capabilities and Limitations. In-depth treatment of the human competencies comes from AI Fluency Framework & Foundations, the suggested follow-on for those who have completed the machine-side course and not yet taken it.